`.claude/ralph-loop.local.md` is the file that the Ralph Loop plugin's cancel-ralph command treats as the sign of an active loop. Ralph Loop is a Claude Code plugin that repeatedly feeds Claude the same prompt so it can iterate on a task. The file records the current iteration number in a field named `iteration:`. The cancel-ralph command cancels the loop by deleting this file:

```bash
rm .claude/ralph-loop.local.md
```